# Annotated listing: building the approval question in Python

A person approving a browser action needs an accurate picture of it. This listing, for the beta browser toolset in Claude's Python SDK, shows the part of a `confirm` callable (your approval hook) that writes the question. `ask_user()` is a function you provide.

```python
import json
from urllib.parse import urlsplit

from anthropic.tools.browser import BetaConfirmContext


def shown(value: object) -> str:                                    # 1
    return json.dumps(value, ensure_ascii=True, indent=2)


def confirm(context: BetaConfirmContext) -> bool:
    name = context.member                                           # 2
    detail = shown(context.input.to_dict())
    page = context.tab_url
    where = shown(page) if page else "a tab with no URL"            # 3
    question = f"Allow {name} on {where}?\n{detail}"                # 4
    if page is None or urlsplit(page).scheme not in ("http", "https"):
        return ask_user(question)                                   # 5
    ...  # remembered approvals for web pages would follow here
```

1. Text from the page can end up in both the URL and the input. With `ensure_ascii=True`, `json.dumps` escapes all characters outside printable ASCII before a person reads them.
2. The context object supplies three things: `member` is the action's name, `input` is its arguments (turned into a dictionary by `.to_dict()`), and `tab_url` is the page address.
3. `tab_url` may be missing, so the prompt falls back to a fixed phrase.
4. The question states the member, the location and the input together, which are the three items a reviewer should see.
5. A tab with no URL, or with a scheme other than `http` or `https`, has no web origin. The answer is returned directly and never stored, so the person is asked on each such call.

In TypeScript the URL field is `tabURL`, and the scheme comes from `URL.parse(page)?.protocol`.